"I don't have exact numbers yet, so should I leave those boxes empty?" asks the creator of a comic-script brainstorming tool who needs both more throughput and a higher monthly ceiling. On Claude Platform on AWS, the **Request higher limits** form in the Claude Console needs every field filled in, but rough estimates are fine for the numbers.

- **Which models?** Pick the models that need higher limits.
- **Peak tokens per minute:** peak **Input** and **Output** tokens.
- **What are you building, and why do you need higher limits?** Describe the use case and the reason. A request for a higher tier or spend cap belongs here too.
- **Expected monthly spend:** a whole number of US dollars, such as 3000.
- **Contact email:** a single address for the reply.

Then the creator clicks **Send request**, and Anthropic support answers by email.